**Comparison: Below and Above Tiers in One Social Studies Lesson**

When Anthropic's `k12-lesson-differentiation` skill tiers a social studies lesson, the below-level and above-level worksheets share a core and diverge in defined ways. Rule R6 of the skill's social studies reference, "Invisible modifications," tells Claude to keep one essential question, one source context and one core task across the below, at and above tiers where pedagogically possible, changing only the supports. Rule R7 adds that every level's worksheet orders its tasks by progressive cognitive demand.

| Aspect | Below tier | Above tier |
|---|---|---|
| Essential question | Shared | Shared |
| Primary source(s) | Same by default, complexity adjustable | Same by default |
| R7 mechanism | Scaffold fade | Extension quality test |

**Primary sources.** All tiers use the same primary source or sources by default. An adjustment for Below, for instance an annotated excerpt where others read the full document, is allowed only when the core analytical task is fully preserved.

**The Below mechanism.** Embedded scaffolds, the supports printed on a task, are capped at 2 on Task 1 (Scaffolded) and 1 on Task 2 (Guided), then fall to 0 from Task 3 onward (Independent). The exit ticket, a mastery check, carries 0–1. The target is a real 2 → 1 → 0 fade.

**The Above mechanism.** An extension must be at least one of four types. A new cognitive operation is a Bloom / Webb DOK (Depth of Knowledge) shift from sourcing or describing to corroborating, evaluating or arguing. Historiographic or disciplinary insight raises a scholarly debate, interpretive tension or methodological question. A forward-standard preview brings in a real analytical demand from the forward-progression standard, beyond its vocabulary. An open generative task has the student produce a historical argument, counterargument, civic proposal or map with a claim.